**Surely a model that supports `budget_tokens` also lets me turn thinking off? Claude Mythos Preview says 400.**

That assumption doesn't hold for Claude Mythos Preview. On the Claude Messages API it handles the `thinking` field this way:

| What you send | Result |
| --- | --- |
| No `thinking` field | Adaptive thinking |
| `"adaptive"` | Adaptive thinking |
| `"enabled"` | Extended thinking |
| `"disabled"` | 400 error |

Adaptive thinking means Claude determines whether and how much to think. Extended thinking means it works against a token budget, which you must supply in `budget_tokens`. Since Claude Mythos Preview accepts both, pick `"adaptive"`. If your real aim is responses with no thinking text, set `display` to `"omitted"`, which leaves thinking blocks empty without changing what Claude generates or what you're billed.